**Q: I saw something called BoldTrail in the Claude marketplace. What does it actually do?**

The BoldTrail plugin connects Claude to your BoldTrail account so that you can work your database in plain language. Its listing in the Claude marketplace carries the tagline "Take action with BoldTrail". You describe what you want in ordinary words, such as finding a contact by name or tag, adding a note, creating a task or booking an appointment, and the plugin performs the action as you in BoldTrail. It is meant for real estate agents, team leads and brokers who use BoldTrail, and it requires a BoldTrail account.